An operator notices that a Claude Managed Agents (beta) session is processing the wrong batch of documents through a dynamic workflow run and wants the work ended. The agent has to do the stopping, because none of the events a client can send terminates a run. The operator's code therefore sends a `user.message` that tells the agent to stop its runs. If the session sits `idle` with `budget_reached`, that send fails with a 400, so the budget must first be increased or taken off. A run that was ended on request reports `result.type: "stopped"`.